**Hiding inputs from a co-browsing support agent**

A developer who wants a support agent to help with a form without seeing certain inputs identifies those inputs with CSS selectors and lists the selectors in the SDK settings. In the Zoom plugin's Form Completion Assistant use case (a partner-built plugin in Anthropic's knowledge-work-plugins GitHub repository), the selector string goes under `maskCssSelectors`, next to `maskType: "custom_input"`. Both keys sit inside the Zoom Cobrowse SDK's `piiMask` object.

```javascript
piiMask: {
  maskType: "custom_input",
  maskCssSelectors: ".pii-mask"  // Hide sensitive fields
}
```